**Q: My chat app uses the Claude API. How can it answer something like "What time is it?" when the answer changes every second?**

Give Claude a tool function, which is a Python function in your application that Claude can call when it needs additional data to help a user. Tool functions address two needs that come up often in applications built with Claude: access to real-time information and the ability to perform actions.

For your example, you would write a date/time tool that returns the current time. When a user asks "What time is it?", Claude would call that tool to get the current time. A tool that sets a reminder is an example on the action side.